Sofia, a QA engineer at a language-tutoring startup, needs a mock reply for her tests of the code that blanks out an entry in the tutor agent's memory history. She would rather copy real field names than guess.

The Claude API's beta Redact a Memory Version endpoint has an example 200 response with thirteen fields:

```json
{
  "id": "id",
  "created_at": "2019-12-27T18:11:19.117Z",
  "memory_id": "memory_id",
  "memory_store_id": "memory_store_id",
  "operation": "created",
  "type": "memory_version",
  "content": "content",
  "content_sha256": "content_sha256",
  "content_size_bytes": 0,
  "created_by": {
    "session_id": "x",
    "type": "session_actor"
  },
  "path": "path",
  "redacted_at": "2019-12-27T18:11:19.117Z",
  "redacted_by": {
    "session_id": "x",
    "type": "session_actor"
  }
}
```

The object is a memory version, one recorded change to a memory, and `"created"` is an example value of `operation`. Sofia adds a second mock for retrieval, because a redacted version is retrieved with `content`, `path`, `content_size_bytes` and `content_sha256` set to `null`.